Identical results came back two days running, yet a robotics startup's checker gave a different verdict on the second day. Its developer suspects a bug.

The change can be correct, as the worked example of the Compliance API's daily Security posture check shows. On run 1, the first run for the organization, `oauth_conditional_access` has no stored Activity Feed activity, and the endpoint returns an `attestation` with `state` `review_due`. That fits row 10 of the decision table, Look into. Because it is the first run, a placeholder (a stand-in for the missing activity) is stored at once, with no review. On run 2 the response is the same, but now the placeholder is compared with it, read as an `attested` activity at that `attested_at`. The control fits row 5, Expected: the attestation is not in effect, so act once on `review_due`.